An on-call engineer is paged at night because an ordering agent is failing. He cannot tell whether the cause is a bad prompt, the model, one of the tools that the agent calls, or a service further down the line, and checking each separately would take a long time. Datadog Agent Observability is designed for resolving issues with what Datadog calls full-stack context. It correlates agent telemetry with four other kinds of data: APM (application performance monitoring), logs, infrastructure and RUM (real user monitoring). Datadog says this lets teams pinpoint issues across prompts, models, tool calls and downstream dependencies. Those four places match his list of suspects, so he can view the agent's behavior next to application, log, infrastructure and user data to work out which of them is responsible.